**Aliases at launch and after a resume**

A Claude Code subagent that Claude launched with the alias `haiku` still has that alias after it resumes or gets a follow-up message. The alias came from the per-invocation `model` parameter on the Agent tool call. That parameter is narrower than the `model` field in a subagent definition: the field accepts aliases, full model IDs such as `claude-sonnet-5`, and `inherit`, while the parameter on an Agent tool call accepts model aliases only.